Keeping Claude reachable only in Slack channels, with neither one-to-one DMs nor group DMs, takes a single change in Claude Tag. The same change means that DMs from members who have no Claude account stop billing to the organization. Only an Owner of the Claude organization can make it, and it reverses the default, which is on. The change is turning off the **Allow direct messages** toggle.